Where the route changes models determines how each Claude model gets its own guidance. If the change happens inside a tool loop, write all models' instructions into the shared `system` prompt with a label on each set, because Claude Sonnet 5.5 can ignore appended system messages at that point. Otherwise, add the new guidance at the end of the history, stating that it supersedes the previous model's. That form, also used for other mid-conversation changes on the Claude API, is an appended `role: "system"` message.